# How to read an agent's tool permissions with the Anthropic Terraform provider

Suppose you want to know which permission policy applies to an agent's `write` tool and to its custom tools. The `anthropic_beta_agents` data source in the Anthropic Terraform provider, which is in public beta, reports both through its read-only `items` list.

1. **Find the `write` tool.** Its settings are at `items.tools.agent_toolset_20260401.configs.write`. Only two read-only attributes are there: `enabled`, a Boolean, and `permission_policy`, the permission policy for tool execution.

2. **Open the policy.** A `permission_policy` contains three nested read-only attributes, named `always_allow`, `always_ask` and `auto`. Once you know this shape for `write`, you can reuse it, because custom tools, MCP toolset configs and the `default_config` of `agent_toolset_20260401` all use the same three.

3. **Identify each custom tool.** At `items.tools.custom` there are four read-only attributes. The Strings `name` and `description` identify the tool, `input_schema` is a third String, and `permission_policy` is the fourth attribute.

4. **Handle a missing custom policy.** The attribute `items.tools.custom.permission_policy` may be absent if no policy was set. Treat that case as `always_allow`, which is what an absent policy means for a custom tool.

The paths used in these steps are:

```text
items.tools.agent_toolset_20260401.configs.write.enabled
items.tools.agent_toolset_20260401.configs.write.permission_policy
items.tools.custom.name
items.tools.custom.permission_policy
```